**Quick one: how do I see my token usage in Claude Code, and what's eating my context?**

Those are two different commands.

```text
/usage
/context
```

`/usage` reports your current token usage, with the figures for the current session under the **Session** heading. If you would like the number in view all the time, configure the Claude Code status line to display it continuously.

`/context` answers the second question by showing what is consuming space in the context.

One caution on `/usage`: its Session block shows API token usage and is intended for API users. On Pro, Max, and Ultra plans, the `Estimated cost` figure is not your bill. Subscribers get plan usage bars, activity stats, and a usage breakdown on that same screen.